**No dataset. Faster way to get eval questions?**

I have nothing to test against, and writing cases by hand is slow.

Consider having Claude generate the questions. That suggestion comes from the Claude Cookbook recipe "Building evals" (March 3, 2024), which acknowledges that writing questions and golden answers, the reference answers that model outputs get compared to, can be quite time consuming. The problem arises when you have neither a dataset already available nor a way to create one without producing questions manually. Using Claude as the question writer is one such way. The recipe also points out that this work is typically a one-time fixed cost, because questions and golden answers very rarely need rewriting once they exist.